**Q: Slack admin here. What do I have to do to get Claude Tag running?**

Anthropic lists three admin steps for Claude Tag, its product that lets people tag @Claude in Slack channels and delegate work to it. You pair Claude Tag with a Slack workspace, you grant it access to tools, and you set a monthly spend limit. The limit is set per month, and setting it is the admin's job along with the pairing and the tool access. These steps come from Anthropic's June 23, 2026 announcement, when Claude Tag became available in beta for customers on Team and Enterprise accounts.